`tool_reference`, `mcp_tool_reference` and `mcp_toolset_reference` are the three reference types for the `tool` field of a `tool_addition` or `tool_removal` block in Claude's mid-conversation tool changes beta. The first names a tool declared in `tools`:

```json
{"type": "tool_reference", "name": "get_weather"}
```

The second points to one MCP connector tool using `server_name` and `name`. The third covers a whole MCP toolset and takes `server_name`. One of these is used unless the block defines a tool in the message itself.